Stated distinctions between intents are an addition to examples in a Claude ticket-routing prompt, meant for intents that are particularly nuanced. Besides giving real customer messages with their underlying intent, the prompt says what sets each intent apart. Invoice Clarification and Payment Processing, for example, both concern billing, so a prompt could spell out what separates them. The purpose is to let Claude, such as `claude-haiku-5-5` in a routing service, apply that same distinction to other tickets.